**Invite domains versus discoverable domains: same thing?**

They are separate lists in the Compliance API's effective settings response (`GET /v1/compliance/organizations/{organization_id}/settings`), and they control different routes into the organization.

`allowed_invite_domains` contains the email domains allowed for invitations. Claude Team and Enterprise admins know it as "Allowed email domains". Be careful about treating it as a hard boundary everywhere, since some Claude Console organizations can also invite people from other domains.

`discoverable_domains` contains the email domains whose users can find the organization themselves, then join or ask to join. It matches the "Discoverable" setting in the list of domains.

Both are `string_list` settings, so each `value` is an array of strings.